**Q: I'm new to the Zoom plugin for Claude. How is the general Zoom skill supposed to decide which specialist skill handles my question?**

The partner-built Zoom plugin in Anthropic's knowledge-work-plugins GitHub repository includes a routing implementation reference for its `zoom-general` skill. That reference gives a concrete TypeScript model for passing a complex developer query from `zoom-general` to the more specialized Zoom skills.

It assumes Node.js 18+ as the runtime and TypeScript 5+ as the language. The input is a free-form developer prompt. The output is a deterministic handoff contract, a structured decision that names a primary skill, lists chained skills to use alongside it, gives a rationale, and includes follow-up questions if they are required. Routing is expected to give the same result for the same normalized prompt.